The scoring formula in the hiring-screener skill, from Anthropic's Small Business plugin, is the same for every candidate:

```
weighted = sum(score ÷ 3 × weight) over scored criteria
```

A 3 earns a criterion's full weight, a 2 earns two-thirds, a 1 earns one-third and a 0 earns none. Dashes, which mark criteria that cannot be assessed from what was submitted, are excluded from both numerator and denominator so that a missing fact does not act like a zero. The result is reported as a percentage of assessed weight.